Among Claude's three usage and cost APIs, the Usage and Cost Analytics API (beta) alone serves both products. A Claude Console (Claude Platform) organization calls it with an Admin API key (`sk-ant-admin01-...`) or another Admin API credential. A Claude Enterprise (claude.ai) organization calls it with an Analytics API key. The other two, the legacy Usage and Cost API and the legacy cost and usage endpoints of the Claude Enterprise Analytics API, are each limited to one product.